**When to pick an `org:admin` token over an Admin API key in Terraform**

Changing who belongs to a workspace, an external key, or an OpenTelemetry destination through the Anthropic Terraform provider on the Claude API calls for a token with the `org:admin` scope. That token comes from a federation rule with `org:admin` or from logging in with `--scope org:admin`. An Admin API key counts as an accepted credential for these resources, and for workspaces and the organization user data sources, but those three kinds of change should go through the token. None of these resources or data sources take a workspace-scoped Developer API key.